A 2–5% speed gain across HTTP serving and real-world workloads such as `next build` and `tsc`, which Anthropic credited to cross-language optimization, came together with a binary 19% smaller on Linux and Windows. Anthropic published these figures on July 16, 2026 as results for the Rust version of Bun, which Jarred Sumner migrated from Zig with Claude Code.